Every week a senior developer at a ticketing company opens a large finished change and realizes the approach was wrong from the start. By then, redoing it is slow. Anthropic's AI-native SDLC playbook describes this as the traditional pattern: how the change will be made stays in the engineer's head, or at best in a ticket comment, and the first thing a reviewer sees is the finished diff.

Its recommended default starting point for the Build stage is Claude Code plan mode, in which Claude can read the codebase without changing anything. The engineer supplies the approved `spec.md` (the requirements and design spec from the Design stage), lets Claude interview them, and corrects the written plan before any code is written. The approved version is committed as `plan.md`, which later stages check against.